Nine methods are required of a Windows listener class that handles Zoom Meeting SDK meeting events, according to the Zoom plugin's guide in Anthropic's knowledge-work-plugins repository. One, `onAppSignalPanelUpdated`, is specific to Windows and mandatory there. Eight are cross-platform: `onMeetingStatusChanged`, `onMeetingStatisticsWarningNotification`, `onMeetingParameterNotification`, `onSuspendParticipantsActivities`, `onAICompanionActiveChangeNotice`, `onMeetingTopicChanged`, `onMeetingFullToWatchLiveStream` and `onUserNetworkStatusChanged`. All belong to IMeetingServiceEvent, found in `SDK/x64/h/meeting_service_interface.h`.